**The commerce-architecture skill: where a rule lives**

The commerce-architecture skill of the commerce-builder plugin (anthropics/commerce-agents) assigns an agent's rules to three layers:

- A tool's description, built by `build_tools` in each role's `tools/registry.py`, holds rules that apply while one call's arguments are filled in.
- The static prompt, built by `build_static_system` in each role's `prompt.py`, holds rules for most turns: cart and checkout, the staged-write contract, presentation grammar, tool order and trust rules.
- A skill, loaded on demand, holds a multi-step procedure that a minority of requests need.

If the core journey needs a rule on most conversations, that rule moves a layer down.